Reading interactions from Zoom's Quality Management API takes one of two GET requests. For the list, the path is `/qm/interactions`; for the detail of a single interaction, the path adds its identifier and becomes `/qm/interactions/{interactionId}`. The Zoom plugin's endpoint inventory, kept in Anthropic's knowledge-work-plugins GitHub repository, names the list operation `ListInteractions` and the detail operation `InteractionDetail`.